A piano teacher wants a small panel of his own design on the first screen of his phone, and none of the ready-made ones suit him. He has an iPhone and an iPad, his studio partner uses Android, and he has never written an app.

He can ask Claude to build it. Anthropic's update "Make your own phone widgets with Claude" says users can ask Claude to build custom widgets for an iPhone, iPad, or Android Home Screen, so all three devices in the studio are covered. Two conditions apply. Widgets are available in beta on the Pro, Max, and Ultra plans, which means the teacher needs one of those three plans. He also has to update the Claude app to get started. With an eligible plan and the updated app, he asks Claude for the widget he wants.